**We're on a Team plan and use Claude's memory. If I open one of those Incognito chats, it stays out of memory, but our usual data retention settings still cover it. Have I got that right?**

You have. For people who use memory on a Team or Enterprise plan, standard data retention settings apply to Incognito chat. What Incognito changes in the Claude app is the link to memory: the conversation starts from a clean slate, neither drawing on memory nor adding to it, and your regular memory and conversation history remain untouched. Anthropic suggests it for sensitive brainstorming, confidential strategy discussions, or simply a fresh conversation without context from previous chats.